To learn what changed between two versions of an Anthropic C# SDK package, read the changelog that belongs to that package. Release notes and version history are kept per package: changes to the Vertex AI provider are recorded in the Anthropic.Vertex changelog, and changes to the core SDK are recorded in the Anthropic changelog. A reader who opens the top-level changelog of the anthropics/anthropic-sdk-csharp repository instead will see only a list of the packages.